Suppose a typed params struct fills a `data` object with a first name, and you need to send an undocumented `last_name` within that same object. The Anthropic Go SDK, the Go client for the Claude API, handles nested body fields through a path written in sjson syntax (github.com/tidwall/sjson), here `"data.last_name"`. The request option that takes this path is `option.WithJSONSet()`. The `Foo` names below are invented for illustration.

```go
params := FooNewParams{
	Data: FooNewParamsData{FirstName: anthropic.String("John")},
}
client.Foo.New(context.Background(), params, option.WithJSONSet("data.last_name", "Doe"))
```